Claude Tag, the Claude agent in Slack, handles code work inside the session's sandbox, an ephemeral cloud working environment built for the thread. Claude clones your GitHub repositories into the sandbox, makes its edits there, and then pushes the changes back to GitHub. They arrive as a branch or a pull request.